The macOS message **An update is ready to install. Claude is trying to add a new helper tool.** is a request for an administrator's credentials that can appear before a Claude Desktop update installs, when the Mac's user is not an administrator. On agency Macs connected to Claude for Government, the user can click **Cancel** and keep working, and the request returns later. Claude Desktop 18.57950.0 or later can first show **Claude needs an administrator to update** or **Update with admin password**; macOS then asks once the user starts the update from there.